**Three thread rejections tied to the organization**

Three causes of a rejected `thread` request on the Claude Messages API depend on the organization. Having HIPAA readiness enabled rules out message threads (beta), and so does having Inference hooks turned on. The third cause also involves the request: it sets `fallbacks`, which the organization isn't able to use together with threads. A `thread_unsupported_request` error (status 400) reports them in `error.details.unsupported` as `hipaa`, `inference_hooks`, and `fallbacks` respectively.